**How do I know the login went through?**

A hotel group's developer has put the housekeeping schedule behind an MCP server so that front-desk staff can ask Claude which rooms are ready. The server sits on a private network and is reached through an MCP tunnel in Claude Enterprise, with OAuth sign-in against the company's identity provider. Before announcing it, he needs a clear pass signal and is considering digging through server logs for one.

claude.ai gives that signal directly. On a device that can reach the OAuth authorization endpoint (the sign-in URL that the browser loads), he connects the connector from his own connector settings. He signs in, then approves access. When OAuth sign-in through the tunnel works, the connector shows as connected after those two steps.

That status covers the sign-in. Checking the schedule server's tools is a separate step, done by testing the tunnel with a tool call.